**Desktop or webpage: picking the right Claude tool**

Start from the surface that Claude has to work on. If the task is to move between webpages, read their contents, and interact with them in a browser you run yourself, the matching feature is the browser use tool. If the task calls for controlling a desktop computer environment through the Messages API, the matching feature is the computer use tool.